**Giving instructions with a sprained wrist**

After a climbing fall, Birgit, a project coordinator at an architecture studio, types slowly with one hand. She still has a Word brief to revise and an Excel schedule to update, and writing out detailed requests to Claude takes longer than she would like.

Claude for M365 includes Dictation, a feature that lets users speak prompts instead of typing them. A prompt is the request or instruction a person gives Claude. Claude for M365 is the set of Claude-powered add-ins that run inside Excel, PowerPoint, Word, and Outlook, and Dictation is one of the features that span those apps. With her brief open in Word, Birgit can use Dictation to say aloud, "Shorten the introduction and use tracked changes," in place of keying it in. She can speak her request about the Excel schedule the same way.